Ben runs Claude Code's self-hosted Agent Proxy as a systemd service on a VM. He wants to add one more header name to the list that gets removed before requests are forwarded, without rewriting the service file.

He runs `sudo systemctl edit agent-proxy` and adds an `Environment=` line under a `[Service]` line:

```
[Service]
Environment=SELF_HOSTED_AGENT_PROXY_STRIP_HEADERS=X-Forwarded-User,<existing-header>
```

This line overrides the same variable in the service file, so it must hold the whole value, including the names already listed. Ben then restarts the proxy.

One exception matters. If an `EnvironmentFile=` file sets the variable, that file wins over every `Environment=` line, and the edit belongs in that file. He also restarts promptly, since downtime longer than a runner's lease can make the runner exit and interrupt its sessions.